The `environment:production` ending in a `subject_prefix` limits a Workload Identity Federation (WIF) rule to GitHub Actions runs that deploy through that environment, because environment-gated deployments carry a `sub` of the form `repo:<owner>/<repo>:environment:<name>`. It is the pattern to use for deploy jobs that call the Claude API. Gate the same environment with required reviewers in GitHub.

```json
"match": {
  "subject_prefix": "repo:your-org/your-repo:environment:production"
}
```